Some Claude API responses carry no workspace ID in their headers. An Admin API request is one case, because its credential doesn't resolve to a workspace. A request rejected before authentication finishes, such as one that returns a 401 error, is the other. Code that logs the workspace for each response should allow for both cases, since in each of them the API omits the `anthropic-workspace-id` header that normally identifies the workspace.